**Q: Is there any Anthropic training aimed at researchers, and how much of my week would it eat?**

Yes. Claude Academy has a course called AI Fluency for Scientists, currently in beta. It is a structured program that teaches you how to approach your scientific work in an AI-fluent way. The time commitment is small: 40 lessons adding up to about 3 hours in total, with each lesson running between 2 and 7 minutes. One thing to know before you start is that the course offers no completion badge, so you won't receive one after the last lesson. What you take away are the things you build, including a five-task benchmark and a weekly paper-finding agent.